Identity mapping and access controls have to be in place before an engineer at a listed enterprise can run an AI tool against production data, in the view of Quantium executive Justin Spratt. Because smaller organizations face fewer such constraints, he said, pilots often start with them. Spratt gave governance as his answer when Anthropic asked where enterprise-scale rollout of Claude Code becomes difficult, adding that Claude Cowork runs into the same obstacle.